A recipe-planning bot in Python keeps its own copy of the conversation so that it can restart after a parsing failure. Its developer appends messages in whatever order seems handy and wants a dependable sequence.

The bot uses the Claude API Python SDK's beta tool runner, `client.beta.messages.tool_runner(...)` with `stream=True`, which yields one stream per turn. For each stream, take `stream.get_final_message()`, append it as the assistant turn, and check `stop_reason`. Only when the turn continues, append `runner.generate_tool_call_response()`, the matching `tool_result` user turn, provided it is not `None`.

```python
for stream in runner:
    for event in stream:
        print(event.type)
    message = stream.get_final_message()
    history.append({"role": "assistant", "content": message.content})
    if message.stop_reason not in ("tool_use", "pause_turn"):
        break
    tool_turn = runner.generate_tool_call_response()
    if tool_turn is not None:
        history.append(tool_turn)
```

The `stop_reason` check comes before the tool response because `generate_tool_call_response()` executes the tools. A paused turn has no tool response.